**A description that lets Claude answer a projector request**

When a staff member asks for a room with a projector, Claude can list the available rooms and explain that the tool doesn't show which ones have projectors, provided the description states that limit. The text below does so, and also covers getting a room ID before booking and not looking up who booked a room. It is the docstring of the MCP tool `find_available_rooms`, written with the MCP Python SDK.

```python
"""Find rooms that are available for one hour and seat enough people.

Use this tool to get a valid room ID before calling book_room.
Do not use this tool to see who booked a room.
It returns each room's ID, name, and seat count but no equipment details.
"""
```